# Tasks and Events in the Model Context Protocol: an introduction

The Tasks and Events Working Group (WG) is a Working Group of the Model Context Protocol (MCP), and its name reflects a mission in two halves. One half is to keep developing Tasks. The other is to define how an MCP server tells its clients, proactively, that some state has changed.

**Tasks.** MCP already has a foundation for durable asynchronous execution, and it is called Tasks. It takes the form of an extension with the identifier `io.modelcontextprotocol/tasks`, and it is specified in SEP-2663: Tasks Extension. A SEP is a numbered proposal document for the MCP specification.

**Events.** The group's charter describes the starting problem: a client finds out about a server-side update either by polling or by holding an SSE connection open. The charter commits the group to specifying a standardized callback mechanism, webhooks or something similar, through which a server can push a notification when new data is available. That mechanism is to carry defined ordering guarantees, and the guarantees are to hold across all transports.

The specification work is done in SEPs that define four things:

1. the trigger/callback mechanism,
2. the subscription lifecycle,
3. delivery semantics,
4. event ordering guarantees.

The events specification is SEP-3415: Events Extension. A reader studying durable asynchronous execution therefore starts with SEP-2663, and a reader studying server-initiated notifications starts with SEP-3415.